Keeping a sandbox's allowed API routes tied to its own Claude Managed Agents session depends on the paths written in the policy, since NVIDIA OpenShell checks method and path and does not look at credentials. With a wildcard in those paths, a sandbox holding a credential for some other session could use the same routes on that session too. The OpenShell quickstart in `anthropics/claude-quickstarts` avoids this by having `on-work.sh` substitute real values for each session, which is why the `SESSION_ID` and `ENVIRONMENT_ID` placeholders must stay in `policy.yaml`.